# Runbook: replacing an existing Agent Sandbox controller

This runbook applies to non-GKE Kubernetes clusters that host self-hosted Claude Managed Agents sandboxes. When `install-agent-sandbox.sh` meets an existing Agent Sandbox controller or its CustomResourceDefinitions, it reports them and makes no change. The exception is a controller whose image names the script's recorded digest; a tag alone does not count.

**When `--replace` applies.** The flag substitutes the script's version for a controller installed by the script or by `kubectl apply`, and it also completes a first run that stopped part way. A controller managed by Helm or another tool must be changed only with that tool.

**The risk.** `--replace` does not look before installing. It proceeds over a newer release, or beside a controller in another namespace.

**Checks to make first.**

1. See what is deployed:

   ```sh
   kubectl --context CONTEXT get deployments --all-namespaces
   ```

2. Download the manifest from the address that `--help` prints and save a copy as `dry-run.yaml`.
3. In the copy, swap the controller's image for the one `--help` prints, which carries the digest. If you use your own `--image` copy, write that name, then `@`, then the digest.
4. Ask the cluster what it would refuse, with no change made:

   ```sh
   kubectl --context CONTEXT apply --server-side --dry-run=server -f dry-run.yaml
   ```

5. Confirm that the manifest still serves every API version other applications use.

**Reading the result.** A refused object means you should not use `--replace`, since the install would halt midway. `Warning: failed to migrate` at the start of a line is no refusal, and a namespace-not-found error is normal after an interrupted first run.